Security engineer Henrik locked his gateway down tightly, and now nothing gets in. When he tries to register it for Claude, his logs show 401 on both incoming test requests.

One of those rejections is correct and the other fails him. The connection check in the **Connect a gateway** dialog of Claude Tag's **Federated agent access** expects 401 or 403 for the token whose subject isn't his organization, but it also expects 2xx for the token issued for his **Control subject**.

When a gateway turns away every token, that one included, the usual explanations are that the control subject is missing from its configuration or that one of these settings is wrong:

- issuer
- audience
- key

Henrik should confirm the gateway knows the control subject, review those three settings, and run the check once more.